**I saved the old `ca.crt` and `ca.key` like I was told. How do I actually use them to revert a Docker Compose tunnel?**

First confirm that the old CA is active and has more than 90 days left, since going back on a Claude Enterprise MCP tunnel depends on both. From the deployment directory (on the first host if you added hosts), point `/path/to` at the saved files:

```bash
sudo install -m 0400 -o 65532 -g 65532 /path/to/ca.crt /path/to/ca.key data/own-ca/ &&
  docker compose run --rm -T setup
```

Verify `data/tls.crt` against the old `ca.crt`, confirm the proxy reloaded, and copy the certificate to each added host. Complete all of this before anyone revokes the new CA, and leave the old one unrevoked. Revoking the unused certificate is the last step.